**I'm puzzled. Claude Security found SQL injection that lets someone read and modify our data, yet it's only marked High. Why not Critical?**

Check whether the flaw sits behind a login. In Claude Security (in beta for Enterprise plans), High means serious impact that stops short of Critical. That happens when the attacker needs a login or a victim's action, or when the damage is partial, for example when data can be read but not changed. SQL injection behind a login that allows reading and changing data is the typical High example. Critical is reserved for issues that anyone can exploit over the network with no login, no victim action and no special conditions, and that allow both reading and changing data.